**Effort sweep, baselines and instructions on Claude Fable 5.2**

An effort sweep tests the model at different effort levels, the setting that controls how deeply it thinks. Migrating from Claude Fable 5.1 to Claude Fable 5.2 means running that sweep again on your own evals and setting new baselines for cost and latency. Alongside the measurements, review the system prompts, skills, and other instructions that were designed for earlier models before reusing them.